**BM25 step 1: tokenizing the query**

BM25 (Best Match 25), a lexical search algorithm for RAG (retrieval-augmented generation) systems, begins by tokenizing the query. Tokenizing here means breaking the user's question into individual terms. Claude Academy's course "Building with the Claude API" illustrates the step with the query "a INC-2023-Q4-011", which becomes ["a", "INC-2023-Q4-011"]. The later steps count and weight each of these terms.